**Q: A colleague told me GleanMark has tools for counting filings and separate ones for pulling evidence. Is that so, and what are they called?**

Your colleague is correct. GleanMark, the trademark research plugin in the Claude marketplace, includes both kinds. Its counting tools include `count_filings_by_period` and `count_trademarks_by_attributes`. The plugin's listing mentions counting questions among its examples, such as how many applications were filed in a year. Its evidence tools include `get_coexistence_evidence`, `get_crowded_field_evidence` and `get_disclaimer_evidence`. All five only read, since none is among the four GleanMark research tools that save analysis to a user's account. GleanMark's data, according to the listing, spans over 14 million USPTO filings plus Trademark Trial and Appeal Board proceedings and opinions.